**Skip Claude Code's login choice screen?**

*Setting up Claude Code for several developers. Every one of them gets asked which login method to pick. Can that screen be skipped?*

A setting was built for this. Claude Code 1.0.32, released June 24, 2025, added `forceLoginMethod`, whose purpose is to bypass the login selection screen, the step where a user chooses how to sign in.

The setting arrived in 1.0.32, so your developers need that version or a newer one. Each of them can confirm what they have installed by running this from the shell:

```
claude --version
```